Some Claude API samples for the Anthropic C# SDK filter response content with `Select` and `OfType<TextBlock>()` without showing a `using System.Linq;` line. They rely on a project setting that `dotnet new console` enables, named `ImplicitUsings`. In a project whose `.csproj` lacks `<ImplicitUsings>enable</ImplicitUsings>`, the developer writes the needed imports by hand, choosing from lines such as `System.Linq`, `System.Collections.Generic`, `System.Threading.Tasks` and `System.IO`.

```csharp
using System.Linq;   // needed when ImplicitUsings is not enabled

foreach (var text in response.Content.Select(b => b.Value).OfType<TextBlock>())
{
    Console.WriteLine(text.Text);
}
```